Plugins received four changes in Claude Code 2.1.221. Those installed from `/plugin` activate immediately when safe, instead of always requiring `/reload-plugins`. The `/plugin install` command refreshes a stale marketplace catalog and retries before reporting a plugin not found. Plugins accept `"."` as a `skills` path. Finally, `claude plugin validate` warns when a marketplace or plugin name would be rejected by Claude Desktop's managed marketplace sync.